When an integration builds its own HTTP requests to the Claude API, the choice of API version is made in the request itself. Moving such a caller from `2023-06-01` to `2026-10-21` means setting the new date in one header, `anthropic-version`. This Messages API call to `claude-opus-5-6` shows it next to the other two headers:

```bash
curl https://api.anthropic.com/v1/messages \
  -H "content-type: application/json" \
  -H "x-api-key: $ANTHROPIC_API_KEY" \
  -H "anthropic-version: 2026-10-21" \
  -d '{
    "model": "claude-opus-5-6",
    "max_tokens": 1024,
    "messages": [{"role": "user", "content": "Write a haiku about rain"}]
  }'
```

Release the header change together with the fixes for the new version's breaking changes.